**Why "Write another sentence" gets an unrelated reply from the API**

An unrelated sentence comes back when "Write another sentence" is sent to Claude as the only message in a new API request, even if the previous request asked "What is quantum computing?" and received a solid explanation. The follow-up arrived with no context, so the topic of the reply is random. The cause is the statelessness of the Anthropic API, which keeps no record of the earlier question or of Claude's answer to it.